**Q: A script of mine deleted something in Linear by mistake. Is it gone for good? And how is deleting different from archiving?**

It is recoverable for a limited time, because Linear uses soft deletes. According to the `linear-api` skill's reference in Anthropic's claude-tag-plugins repository, mutations whose names end in `Delete` (written `*Delete`) move a record to the trash, where it can be recovered for 30 days. Mutations ending in `Archive` (written `*Archive`) archive the record, and archived records are recoverable indefinitely.

The difference, then, is the recovery window: 30 days for a delete and no time limit for an archive. To see archived records in the Linear GraphQL API, set `includeArchived: true` on a connection, which is Linear's term for a paginated list field such as `issues`.